The model selector in Claude, the menu where a person chooses which model answers, stopped offering Claude Sonnet 4.6 as of December 8, 2026. The removal applied to both chat and Claude Cowork, on the Free, Pro, Max, and Ultra plans, and it included Claude Desktop and Claude Mobile. Team and Enterprise plans kept Sonnet 4.6. For the affected plans, Anthropic recommends Claude Sonnet 5.5 instead.